**`ZoomCobrowseSDK.init` in the Form Completion Assistant quick start**

`ZoomCobrowseSDK.init` initializes the Zoom Cobrowse SDK in the Form Completion Assistant quick start of the Zoom plugin, found in Anthropic's knowledge-work-plugins repository. It takes a settings object and a callback that receives `success`, `session` and `error`. When `success` is true, the code saves `session` in the variable `sessionRef` and registers event handlers with `session.on(...)`. One handler is shown here.

```javascript
ZoomCobrowseSDK.init(settings, function({ success, session, error }) {
  if (success) {
    sessionRef = session;

    session.on("agent_joined", () => {
      showBanner("Support agent is now helping you");
      trackEvent("form_assistance_started");
    });
  }
});
```